**Q: I'd like to name a tool "Get User, Full Profile" so it reads nicely. Any reason not to?**

Yes. SEP-986, the Final-status Model Context Protocol (MCP) proposal on tool name format created on 2025-07-16, says tool names SHOULD NOT contain spaces, commas or other special characters. Your name has both a comma and spaces. The proposal restricts those two characters because they can cause parsing issues and ambiguity. You can keep a name readable with the characters SEP-986 does allow, which are ASCII letters, digits, underscore, dash, dot and forward slash; `getUser` and `user-profile/update` are examples it lists as valid. SEP-986 is preserved as a historical record, so check the current MCP specification and changelog for the authoritative rule.